# Pull request: send back-end OAuth calls through our MCP tunnel

**Summary.** This change makes our authorization server reachable through our MCP tunnel (Claude Platform, research preview), so Anthropic's back end can complete OAuth despite the server's source-IP allowlist. It has three parts.

**1. Proxy route.** The tunnel proxy's `routes` map gains an `auth` entry beside the existing `mcp` one:

```yaml
routes:
  mcp: http://your-mcp-server:8080
  auth: http://your-auth-server:8080
```

**2. Authorization server metadata.** The response at `/.well-known/oauth-authorization-server` becomes split-endpoint: `authorization_endpoint` names the allowlisted host, and the other URLs name the tunnel.

```json
{
  "issuer": "https://auth.<tunnel-domain>",
  "authorization_endpoint": "https://<your-allowlisted-host>/authorize",
  "token_endpoint": "https://auth.<tunnel-domain>/token",
  "registration_endpoint": "https://auth.<tunnel-domain>/register",
  "code_challenge_methods_supported": ["S256"]
}
```

**3. MCP server metadata.** The response at `/.well-known/oauth-protected-resource` now names the tunnel issuer as the authorization server:

```json
{
  "resource": "https://mcp.<tunnel-domain>",
  "authorization_servers": ["https://auth.<tunnel-domain>"]
}
```

**Rollout.** Part 1 requires a proxy restart after the edit. Use `docker compose restart mcp-proxy` in the Compose environment and `helm upgrade` in the cluster.

**For reviewers.** Replace `<tunnel-domain>` with the domain assigned to our tunnel and `<your-allowlisted-host>` with the public hostname we already use. Please check that the `issuer` in part 2 and the entry in `authorization_servers` in part 3 are the same URL.

**If the proxy logs `no route for host` after deployment,** there are two things to rule out. The restart may have been missed after `config.yaml` was edited, or `tunnel_domain` may differ from the exact domain displayed on the tunnel detail page. In the second case, correct the value and restart the proxy again.